**Decision Guide: What to Borrow from Zoom's CRM-Sample and What to Verify**

A developer building a Zoom Phone integration may wonder how far to trust Zoom's CRM sample app at https://github.com/zoom/CRM-Sample. The partner-built Zoom plugin for Claude, found in the anthropics/knowledge-work-plugins GitHub repository, answers this in its phone skill's reference file `crm-sample-validation.md`. Its rule is to use the sample as an architectural reference and not as a canonical API contract, that is, not as the authoritative statement of what the API sends and receives.

**If the question is about structure, borrow from the sample.** The reference adopts four patterns:

- *Where does Smart Embed go?* It gets its own iframe sidebar component.
- *Where are OAuth tokens handled?* They are handled only on the server, using `next-auth` callbacks.
- *How are the Zoom Phone APIs reached?* An API route reads the session token and makes the call.
- *How does the client hear from Smart Embed?* A client-side event listener receives its message events.

**If the question is about an endpoint's payload, go to the documentation.** The reference advises validating every endpoint payload against the current Phone API docs.

**If the question is about call history fields, add a normalizer.** The advice is to apply migration-safe normalizers, code that puts those fields into a consistent form as shapes migrate.

**If the question is whether on-screen data is real, check the screen's code.** The plugin's review found hardcoded demo records in some screens, sitting alongside live API calls.